While browsing her employer's Shopify storefront, a junior analyst named Aiko notices that the shipping details on a bestseller's page sit far below the buy button. She suspects this costs sales, but her manager wants evidence before anything is redesigned.

Shopify Sales & CRO Skills - Automations.app, a Claude marketplace plugin, includes a skill called shopify-cro-experiments for such cases. It turns a concrete observation from a supplied Shopify storefront URL into a measurable conversion rate optimization (CRO) experiment, meaning a test of whether a change gets more visitors to act.

The skill starts from a storefront URL that is supplied to it and a specific observation from that storefront. Aiko's observation concerns a product page, which is one of the areas the skill is used for. Others include collections, offers, signup and cart recovery. The result is an experiment whose outcome can be measured, which is what her manager asked for.